Deleting one credential from a vault on Claude Platform on AWS counts, for AWS IAM purposes, as updating the vault. The same is true of adding, changing or archiving a credential under `/v1/vaults/{id}/credentials`: each request is authorized by `UpdateVault`. A team that denies `aws-external-anthropic:Delete*`, `Archive*` or `Create*` has therefore not prevented credentials from being removed, archived or added. For a policy that blocks all writes under `/v1/vaults`, the deny list needs `UpdateVault` alongside `DeleteVault`, `ArchiveVault` and `CreateVault`.